Prizes in a coffee roaster's staff learning challenge close at a fixed moment, and the developer tallying entries wants to leave out any Claude course record that changed afterward. The first draft downloads everything and discards late rows in code.

An upper bound can go in the request instead. When the Admin API lists Claude Academy enrollments, `updated_at[lte]` and `updated_at[lt]` set a time to read to:

```http
GET /v1/organizations/academy/enrollments?order_by=updated_at&updated_at[lt]=2026-10-08T18:04:10Z
```

Two conditions apply, as they do to every `updated_at` filter. The request has to sort with `order_by=updated_at` in place of the default `created_at`, and the time has to carry a time zone, such as the `Z` above.

The filter looks at `updated_at`, which moves when a status or badge changes. To see when someone finished, the tally should read `status.completed_at`.